Letting commands reach GitHub, npm, and similar hosts in a third-party (3P) deployment of Claude Desktop takes this entry:

```json
{"host":"$packageManagers","surfaces":["claude","code"]}
```

Letting chats and tasks open public web pages takes this one:

```json
{"host":"*","tools":["WebFetch"]}
```

Everything else stays closed with `"none.invalid"` in cases where no plain host is listed. All of these belong in `allowedEgressHosts`, which gained the forms in v20.3155.1 (2026-12-24), and every device has to be updated first.